**A colleague says Claude Mythos 5.1 is a bigger, pricier tier above Claude Fable 5.1. True? And how do we get it?**

Your colleague has the distinction wrong. Claude Mythos 5.1 offers the same capabilities as Claude Fable 5.1 and shares its specifications and pricing, including the 1M-token context window and $10 / $50 per million input / output tokens. The difference is who can use it. Mythos 5.1 goes only to organizations verified through one of Anthropic's verification programs, and the Cyber Verification Program is one example. You can request access in two ways: apply to whichever program covers your use case, or get in touch with your account team at Anthropic, AWS, or Google Cloud.